Tired of registering each new worker by hand, the engineer behind a podcast transcript summarizer on Compute Engine plans a shortcut: take the first few digits of his service account's ID, add a wildcard, and let anything that starts the same way reach the Claude API.

That shortcut admits strangers. With Workload Identity Federation, a federation rule states which Google-signed identity tokens can be exchanged for a federated Anthropic token. Google's `sub` claim is an opaque number with no stable prefix, so a `subject_prefix` ending in `*` matches arbitrary service accounts across every Google Cloud project. Any one of those accounts could then obtain a federated Anthropic token through his rule.

The fix is to drop `subject_prefix` and put the full numeric unique ID of the worker's service account in `claims.sub`, for example `"sub": "104892101234567890123"`.